A game developer has Claude Code rebuild large asset bundles on a nearly full drive. She keeps checking free space in another window and typing "careful, the disk is filling up" into the chat.

Claude Code v2.1.304 or later can deliver that warning for her. Setting `CLAUDE_CODE_WARN_DISK_FREE_GIB` to a whole number of GiB makes it warn Claude when free space on the working directory's filesystem falls below that amount. The warning is a system reminder that says how much is free.

```bash
export CLAUDE_CODE_WARN_DISK_FREE_GIB=10
claude
```

The value must be plain digits. The reminder is off when the variable is unset, `0`, or written in another form such as `10G` or `7.5`. She has to set it in the environment that launches Claude Code, since a copy delivered through a settings `env` block is ignored.